"Custom visuals in chat" is the Claude Help Center's name for the feature with which Claude builds diagrams, charts, and interactive visuals directly in a conversation. It is in beta on Claude web and desktop. The visuals are generated using HTML and SVG, and users can interact with them, ask follow-up questions, and have Claude adjust them. Photos and illustrations like those from image-generation tools are not part of it.